Every Friday a bookkeeper at a landscaping firm retypes crew hours into a desktop program, and the firm's developer has a spare office PC, logged in as administrator, on which he would like Claude Opus 5.6 to take over.

The feature that fits is computer use, which lets Claude interact with a desktop through screenshots, mouse and keyboard. It is client-side: his application supplies the desktop and carries out each action Claude requests. The current form is the computer toolset:

```python
tools=[{"type": "computer_toolset_20260801"}]
```

The administrator PC is the wrong home for it. Computer use requires a sandboxed computing environment, such as a dedicated virtual machine or container with minimal privileges. He installs the hours program in a dedicated virtual machine, limits its account, and runs the actions there.